An engineering lead at a fund wants to bring an AI coding tool to his investment colleagues. His manager asks whether investment teams at any large firm really use one, and what they use it for.

Millennium, an alternative investment management firm, is an example he can cite. According to Anthropic's article of August 6, 2026, Millennium employees use Claude Code for three kinds of work: writing software, building products and improving workflows. The article says this use extends across many of Millennium's 340+ investment teams. He should keep the figure's wording intact when he repeats it. The number 340+ counts Millennium's investment teams in total, and Claude Code is used across many of them, which is different from saying all of them. Anthropic also describes Millennium as an early adopter of Claude and Claude Code.